Which effort value should code begin with after switching Claude models? On Claude Opus 5 one recommended starting point is `high`, which is that model's default. On Claude Opus 4.8 and Claude Opus 4.7, coding and agentic use cases are pointed to `xhigh`. The value goes in `output_config.effort`, and a recommendation matched to the target model comes from the `claude-api` Agent Skill when a developer runs its `migrate` subcommand.